**Q: Bubble Letter Generator for Claude: what file types come out? Anything a cutting machine can use?**

Yes, the plugin offers an SVG file for cutting machines. The Bubble Letter Generator plugin, listed in the Claude marketplace, delivers its bubble letters in three forms, each with its own purpose. The PDF is for printing, the picture shows a single sign, and the SVG is meant for cutting machines. Choose the PDF when the letters are going onto paper and the SVG when a machine will do the cutting. The picture is described as covering one sign only.